**Errors seem inconsistent in my TypeScript Agent SDK chat app. Sometimes an error result passes quietly and sometimes my process crashes. What's the rule?**

It depends on whether the failing response is the last one. With streaming input, if the last response ends in an error result, the `for await` loop over `query()` yields that result first and then throws. An error result for an earlier response doesn't throw while your prompt generator still has messages to send.

Wrap the loop in `try`/`catch`. Here `messages()` is your async generator of user messages:

```typescript
try {
  for await (const message of query({ prompt: messages() })) {
    if (message.type === "result") {
      console.log(message.subtype);
    }
  }
} catch (error) {
  console.error(error);
}
```